`ToolCollection.run`, in Anthropic's computer-use-best-practices demo (anthropics/claude-quickstarts), dispatches calls from the `computer_toolset_20260801` toolset. Those member calls are ordinary `tool_use` blocks named after the action, such as `left_click` or `zoom`. They carry `toolset_name: "computer"` and have no `action` field in the input. The method routes on `(toolset_name, name)` and folds the name back into `action`, so the explicit `ComputerTool` serves both the hosted and the explicit declaration. Every member is implemented there, including `zoom`, which the toolset enables by default.